Windows claims Ctrl+Esc and Ctrl+Shift+Esc, so the Claude Code extension for VS Code needed other keys on that system. The December 3, 2026 release, version 2.1.335, made the switch for two actions. Opening a new tab was assigned to Shift+Alt+Y, and moving focus to Claude was assigned to Alt+Y.